Support technician Olu keeps receiving logs that say a call stopped, with nothing about why. He asks the developers whether the Windows client can record more. The example in the Windows Meeting SDK guide of the partner-built Zoom plugin (anthropics/knowledge-work-plugins) does so with the second parameter of `onMeetingStatusChanged(MeetingStatus status, int iResult)`.

The integer `iResult` is labeled according to the status it arrives with. When the status is `MEETING_STATUS_ENDED`, the example logs it as the reason. When the status is `MEETING_STATUS_FAILED`, it logs it as the error. These are the two logging lines:

```cpp
// case MEETING_STATUS_ENDED:
std::cout << "[MEETING] Status: ENDED (Reason: " << iResult << ")" << std::endl;

// case MEETING_STATUS_FAILED:
std::cout << "[MEETING] Status: FAILED (Error: " << iResult << ")" << std::endl;
```

With both lines in the client, Olu's logs would distinguish an ended meeting from a failed one and carry the accompanying number.